**`onElicitation` (TypeScript Agent SDK)**

`onElicitation` is a callback option for `query()` in the TypeScript Agent SDK that handles MCP elicitation requests, meaning requests from an MCP server for user input. It is called only if no hook handles the request first. The default is `undefined`, and in that state any unhandled elicitation request is declined automatically. The callback has this type:

```typescript
(request: ElicitationRequest, options: { signal: AbortSignal }) => Promise<ElicitationResult>
```